**Twitter and Microsoft marketing cookies used by Anthropic websites**

`guest_id`, `guest_id_ads`, `guest_id_marketing` and `personalization_id` are Twitter targeted marketing cookies on .twitter.com that last 348 days, while Twitter's `muc` and `muc_ads` sit on .t.co for 400 days. Microsoft's `_uetsid` (1 day), `_uetvid` (390 days) and `_uetmsclkid` (90 days) are set on claude.ai and claude.com, and its `MUID` (390 days) is set on bing.com. Anthropic lists them as Marketing cookies, which are not necessary to deliver its Services.